**I added `external_storage.failed` to my Anthropic org webhook with an update, and now the key events are gone from it. What happened?**

The update overwrote them. On organization webhook endpoints (beta, Claude API), `enabled_events` in an update replaces the entire list of event types, so send everything you want to keep:

```json
{
  "enabled_events": [
    "external_key.failed",
    "external_key.recovered",
    "external_storage.failed"
  ]
}
```

An empty list is the exception. It clears nothing, and the endpoint keeps the event types it already had. When the goal is to stop deliveries altogether, send `"state": "disabled"` in the update or delete the endpoint.